An outcome that reads "fixes the reported bug" does not say which bug, so the agent needs the actual report. Claude Managed Agents (beta) normally starts outcome work from the `user.define_outcome` event alone, and this general wording is the one exception. The report travels in a message placed ahead of the outcome. The resulting shape is a single `initial_events` array on the new session, ordered `user.message` and then `user.define_outcome`.